**Timeline: ABC Legal's move to Claude Managed Agents in 2026**

This sequence follows Anthropic's August 17, 2026 customer story about ABC Legal, a U.S.-based legal document delivery company, and its CTO, Brandon Fuller.

**Before the move.** The company put real time into scheduled tasks and local routines, largely because Claude Managed Agents had only just launched in beta. Fuller now regards this as a detour and advises going straight to Managed Agents.

**The platform decision.** Fuller compared multiple frameworks. The one he chose had to offer versioning, observable sessions, workspace billing, model selection, memory primitives and MCP wiring, and above all it had to leave no infrastructure to babysit. Claude Managed Agents became the company's agentic harness.

**Onboarding business users.** The hard part was cloning a repo and working in Git and pull requests, more than anything about the AI. It worked, and quickly, but Fuller would like the tooling itself to make this easier.

**Spring.** AI spend climbed as the agent fleet went live. ABC Legal tracks every dollar of that spend by vendor, tool, team and use case.

**July.** Spend started falling while usage kept growing, a result of the team's efficiency work.

**As of the story's publication.** Projects in flight included a service photo reviewer, a PagerDuty triage agent, a daily KPI digest and expanded Tuner loops on existing agents. (The Tuner is a weekly agent that proposes prompt or config changes for human review.) The team was also identifying more "X-as-code" candidates, namely notification templates, event routing rules and dispatch logic, that could move into repositories where agents can read them, reason about them and propose improvements.